Dmitri, a consultant, has a meeting next week about a single government agency. He doesn't want a survey of the whole sector. He wants a thorough picture of that one buyer, with support behind each finding.

The govtribe-deep-dive skill in the GovTribe plugin for Claude matches this request. It is for an evidence-backed deep dive on one GovCon (government contracting) record, agency, vendor, program or jurisdiction. The word "one" sets its scope: a single subject, studied closely. Dmitri's agency qualifies, and so would one vendor or one program.

The skill's description also sets a limit: "Do not use for broad market scans or proposal drafting." If Dmitri later needs market sizing, the same plugin has govtribe-market-intelligence for it. If he needs a draft response to a solicitation, that work belongs to govtribe-proposal-workflows.